`/author-commerce-evals`, the eval command in the commerce-builder Claude Code plugin, replaces a shopping case row when the project's decision record in `CLAUDE.md` marks its system absent. This affects rows 3 to 5 when there is no cart and row 8 when there are no orders. In the replacement, the request is made and the reply says the store does not do that and claims nothing. It is checked with `never_calls` on that system's tools, `reply_omits` on the confirmation wording, and `rubric`. A stubbed system keeps its rows, with a skip reason.